A recruiting tool asks Claude, through the Claude API, to review uploaded portfolios. Some uploads are blank or garbled, and for these the app pays for a long explanation of why no review is possible, then throws it away.

A stop sequence fits here. It is a string registered with the request that ends generation when the model emits it, which makes it usable as a content-aware early exit. The developer picks a sentinel such as `<CANNOT_REVIEW>`, registers it as a stop sequence, and tells the model when to emit it:

```
If you cannot review the portfolio, output <CANNOT_REVIEW> immediately.
```

The model then stops at the sentinel instead of spending tokens explaining. This exit depends on what the model finds in the content. The `max_tokens` cap differs: the model never sees it, and it cuts off any response that reaches the limit.